`system_fingerprint` and `model` sit on opposite sides of a split among response fields in the Claude API's OpenAI SDK compatibility layer, the feature that lets official OpenAI SDKs call Claude. `model` is fully supported, as are `id`, `object` and `created`. `system_fingerprint` is always empty, and so are `service_tier` and `logprobs`. The request fields named `service_tier` and `logprobs` are ignored as well, so sending them does not cause the response fields to be filled.